**How do I make Claude Code stop proposing what I should type next?**

That feature is called prompt suggestions, and any one of three methods disables it entirely:

1. Open `/config` and switch off **Prompt suggestions**.
2. In your settings file, set `promptSuggestionEnabled` to `false`.
3. Set the environment variable `CLAUDE_CODE_ENABLE_PROMPT_SUGGESTION` to `false`:

```bash
export CLAUDE_CODE_ENABLE_PROMPT_SUGGESTION=false
```

When the variable and the setting disagree, the environment variable wins, because it takes precedence over `promptSuggestionEnabled`. If you set `promptSuggestionEnabled` to `false` and suggestions keep appearing, check whether your shell exports `CLAUDE_CODE_ENABLE_PROMPT_SUGGESTION` as `true`.